Three places name a Google Cloud project for a ferry-timetable assistant: a shared CI image sets `GOOGLE_CLOUD_PROJECT`, the job sets another variable, and the credentials have a project of their own. The developer wants to know which one the beta SDK client for Claude Models on Google Cloud (Anthropic managed) will use.

The client takes the first of these that is present:

1. A value passed when the client is created: `project` (Go `Project`; Java and Rust `.project()`; C# `GoogleCloudClientOptions.Project`).
2. `ANTHROPIC_GOOGLE_CLOUD_PROJECT`.
3. `GOOGLE_CLOUD_PROJECT`.
4. The project that Application Default Credentials reports, only when the credential type carries one.

Passing the project in code therefore overrides all three of those places. In Python:

```python
from anthropic import AnthropicGoogleCloud

client = AnthropicGoogleCloud(project="my-project-id")
```